Event details for a fundraising gala are scattered across a nonprofit coordinator's laptop, inbox and team chat, and he is tired of pasting pieces into an AI window. Claude Cowork, a tab in the Claude desktop app, takes material in three ways. He can drop in a few files, point Claude at a folder on his computer, or connect an app he uses often, such as Slack, Gmail, Notion or a CRM (a customer relationship management system). With the material in place, he describes the deliverable he wants at the end, meaning the finished item such as a document or spreadsheet, and adds any necessary context. Austin Lau of Anthropic lists these as the second and third steps of getting started in his June 2026 guide. The coordinator might point Claude at his gala folder, connect Gmail, and ask for a one-page vendor status document.